A bioinformatician writing a script to pull readings out of standardized instrument files needs the path from the top of the JSON down to the individual measurements.

These files use the Allotrope Simple Model (ASM), a JSON-based standard for laboratory instrument data. According to the schema overview in the instrument-data-to-allotrope skill of Anthropic's bio-research plugin, the data sits under a `<technique>-aggregate-document` key, where `<technique>` stands for the technique's name. That key contains a `device-system-document` and a `<technique>-document` array. Every entry of the array holds a `measurement-aggregate-document`, which in turn contains a `measurement-document` array:

```json
"<technique>-aggregate-document": {
  "device-system-document": { ... },
  "<technique>-document": [
    {
      "measurement-aggregate-document": {
        "measurement-document": [ ... ]
      }
    }
  ]
}
```

Her script loops over the technique array and then over each `measurement-document` array inside it.